### Lost laptop with a copy of the tunnel's `data/` folder

*An engineer's laptop went missing, and it had a copy of our MCP tunnel's `data/` directory. I can't confirm a key was inside. Claude Enterprise. Can we wait and see?*

Don't wait. Possible exposure of the `data/` directory counts as a compromise, because that directory can hold the private key of your certificate authority (CA) or server certificate. The `mcp-tunnel` Secret is treated the same way, for the same reason.

So any of these that could have been exposed starts the compromise response:

- The CA's private key
- The server certificate's private key
- The `mcp-tunnel` Secret
- The `data/` directory

Your missing laptop falls under the last item, and the response shuts the tunnel down and replaces it.